**Code review: a spend report for one Claude API service**

A developer submitted a reporting job meant to show what a single service spends, using the Usage and Cost Analytics API. It makes these two reads:

```
GET /v1/organizations/analytics/usage
  group_by[]=model
  products[]=messages_api

GET /v1/organizations/analytics/cost
  group_by[]=model
```

The job prints the sum of `amount` with a dollar sign in front.

**Comment 1: units.** `amount` is in cents. Divide by 100 before labeling it as dollars.

**Comment 2: usage parameters.** The report is described as daily, yet without `time_bucket_width` the endpoint returns one row per model for the full range. Add `time_bucket_width=1d` and `limit=1000`, and set `starting_at` and `ending_at` on UTC midnights.

**Comment 3: cost parameters.** Use the same range as the usage read, and add `group_by[]=cost_type` and `group_by[]=token_type` beside `group_by[]=model`.

**Comment 4: uneven filtering.** Only the usage read is narrowed. Both endpoints take `products[]`, `api_key_ids[]` and `workspace_ids[]`, so apply the same filters to each. The other `products[]` values are `message_batches_api` and `managed_agents_api`, and they belong in the list if the service uses those products. A product filter also does not identify a service. Add the service's key or workspace ID, and if it has neither, give it one before trying to measure it separately.

**Comment 5: silent omissions.** Filtering by `products[]` excludes rows with no product as well as traffic credited to a different product. Add an unfiltered read and print both totals so that a gap is noticed.